**Q: I'm an Admin on our company's Claude Team plan and I can add people just fine, but I can't get into the billing page. Is something broken?**

Nothing is broken; that is how the roles are divided. On Claude Team and Enterprise plans, the Admin role covers member management, which happens in Organization settings > Members. Access to Organization settings > Billing is reserved for two roles only: Owner and Primary Owner.

So as an Admin you can invite, remove and manage people, but anything on the Billing page has to be handled by someone who holds the Owner or Primary Owner role in your organization.